A 1-hour cache write on the Claude API costs 2x, compared with 1.25x for the default prompt cache duration. The longer duration targets loops that wait on humans between turns, and it earns back its premium only through the cache misses it prevents. With gaps longer than an hour it costs more than the default. With pauses well short of an hour, a `max_tokens: 0` keep-alive can be cheaper, more so on models whose cache reads are cheapest.